**How to Sequence a Retail AI Program Using Anthropic's Three Steps**

The Enterprise AI Transformation Guide for Retail is a guide from Anthropic, announced on claude.com in an article titled "How leading retailers are turning AI pilots into enterprise-wide transformation." It draws on Anthropic's work alongside organizations seeing measurable return on investment (ROI), and it identifies three steps that separate AI leaders from laggards. For organizations planning their 2026 priorities, the steps run as follows.

1. **Lay the foundation.** Begin with stakeholder alignment and governance.
2. **Launch pilots.** Select them carefully, and start with lower-risk applications.
3. **Scale what works.** Build organizational capability while expanding.

When choosing a first project, consider what Anthropic saw in the retail organizations pulling ahead. Every one of them began with a specific operational problem. They proved value within weeks and then expanded from that starting point.

Expect three obstacles that Anthropic names as going beyond the question of investment:

- E-commerce, point-of-sale (POS), inventory and customer relationship management (CRM) systems were not designed to work together, so technology stacks are fragmented.
- Seasonal demand cycles make ROI difficult to model.
- Teams fluent in both retail operations and AI capabilities are hard to find, and keeping them is harder.

Anthropic reports that the organizations making progress no longer treat fragmented systems, seasonality or scarce talent as reasons to wait.